How much does the choice of model matter when every job is large? A developer at a farming cooperative asks this while building a tool that reviews years of harvest logs. She assumes that cheaper models accept less material.

Among these four Claude models, size limits do not separate them: each has a 1M-token context window and 128K max output. Price does. Base input / output prices per million tokens are:

| Model | Price |
| :-- | :-- |
| Claude Fable 5.2 | $8 / $40 |
| Claude Opus 5.6 | $4 / $20 |
| Claude Sonnet 5.6 | $2 / $10 |
| Claude Haiku 5.5 | from $0.10 / $0.50 |

A month with 10 million input tokens and 1 million output tokens costs $120 on Claude Fable 5.2, $60 on Claude Opus 5.6, and $30 on Claude Sonnet 5.6. The Claude Haiku 5.5 figures are starting prices.